**Code review: a curl query that should explain an idle Claude Managed Agents session**

A pull request adds a curl script for Claude Managed Agents (beta, header `managed-agents-2026-04-01`). When a webhook reports that a session went idle, the script lists the session's events with this parameter:

```
types[]=session.status_idled
```

**Comment 1: wrong name.** `session.status_idled` is the webhook. The session event is `session.status_idle`, with no final "d", and an event listing must filter on the event name.

**Comment 2: ask for the newest event.** Sort in descending order and take one result:

```
types[]=session.status_idle
order=desc
limit=1
```

Spellings vary by client. The general names are `types`, `order`, and `limit`. The CLI uses `--type`, `--order`, and `--max-items`, while C# and Go use `Types`, `Order`, and `Limit`.

**Comment 3: do not page the approver on every delivery.** The webhook fires each time a session goes idle, for any reason, and waiting for approval is only one of them. Read `stop_reason.type` on the event. The value `requires_action` means that the session is waiting on you, and `stop_reason.event_ids` names the events that it is waiting on.

**Comment 4: report denied and paused calls too.** The pull request description promises a list of tool calls that the server denied or paused. That information is in `evaluated_permission` on `agent.tool_use`, `agent.mcp_tool_use`, and `agent.custom_tool_use` events. The planned Go port will read `EvaluatedPermission`, the name that C# shares; Java and PHP use `evaluatedPermission`. For a multiagent session, the script must also list each thread's events.